A consultant tried asking questions about a client's scanned agreements from a cloud session. The first run took hours, and the next morning the whole pile was being parsed again. The README of the Contract Reasoning skill in Anthropic's Claude for Healthcare plugin warns about this: "Run this locally, not in a remote container." Document parsing is heavy work, and its cache lives on disk. Remote environments such as Claude Cowork's cloud sessions or containerized runners have filesystems that are wiped between sessions, so every session re-parses the whole corpus from scratch. Their small CPU allocations also make OCR of scanned documents take hours instead of minutes. The fix is to move to her own machine, where the corpus parses once, is cached by content, and every later question starts instantly.